Sending fewer tokens to the Claude API does not guarantee a smaller bill. A trimming lever can disturb the prompt cache or overlap with another lever, and when Anthropic measured them, not all of them paid off. Judge each one by what it does to the total cost. Because the prompt cache depends on an unchanged prefix of the request, confirm after every adjustment that this prefix is still intact; the feature for that check is cache diagnostics.